**Error codes for problems with credentials**

Credential problems are covered by seven beta error codes in the Claude API. Three concern hosts: `credential_host_in_use`, `credential_host_not_allowed` and `credential_host_restricted`. The other four are `credential_already_exists`, `credential_auth_required`, `credential_limit_exceeded` and `credential_read_only`. For every one of these codes, the Claude API's Beta reference defines an error details object that holds the code in its `error_code` field, such as `BetaCredentialReadOnlyErrorDetails` for the last of them.